Strong widget sales with only 5 units left in stock are a reason for caution. More promotion at that point could empty the shelves and frustrate buyers. In place of "Push widgets harder," the better response carries a flag: "Before pushing, confirm inventory. Consider promoting a similar alternative or pausing until restock." This example belongs to the inventory-constraints gotcha in the content-strategy skill, which Anthropic includes in its Small Business plugin to guide Claude's promotion advice.